# Questions and answers: per-session flags in the Claude Code CLI

**Which flag lets Claude Code automate or test a website?**
Run `claude --chrome`. It enables Chrome browser integration for web automation and testing.

**How can Claude receive notifications from an MCP server during a session?**
Use `--channels`, a research preview flag that lists the MCP servers whose channel notifications Claude should listen for. Entries follow the pattern `plugin:<name>@<marketplace>`, with spaces between them, as in `claude --channels plugin:my-notifier@my-marketplace`.

**Does `--channels` work with any sign-in?**
No. Anthropic authentication is required, through either claude.ai or a Console API key.

**Is there a way to run without skills for one session?**
`claude --disable-slash-commands` does that. Despite its name it is not limited to commands, since it disables all skills and all commands for the session.

**What values does `--effort` take?**
The options are `low`, `medium`, `high`, `xhigh`, `max`, and `ultracode` (the last needs v2.1.203 or later). Not every model offers every level. A typical call is `claude --effort high`.

**Will `--effort` change my saved configuration?**
It will not. For the current session, on the main conversation's model, the flag takes priority over the `modelSettings` and `effortLevel` settings, and the value doesn't persist afterward.